With an audit approaching, a company's head of governance must brief both engineers and executives who have no technical background, and she prepares every report by hand. She asks what connecting Vanta to Claude would let her do. Vanta's listing in Anthropic's Powered by Claude directory names three things. Through its Model Context Protocol integration with Claude, which provides a natural language interface for compliance data, users can query audits, controls, and evidence directly, automate reporting, and accelerate audits. The listing says this makes trust management "faster, more transparent, and accessible to both technical and non-technical stakeholders." That last point fits her mixed audience. These benefits are Vanta's claims as stated in its listing.